Mei handles growth for a coffee subscription company. A new welcome discount goes live next week, and she has a list of worries: whether the coupon works at checkout, whether one customer can claim it twice, and whether people who opt out actually stop getting mail.

The `marketing-email-testing` skill in Proxy Mail QA, a Claude marketplace plugin that provides test inboxes, tests an app's marketing and offer emails. Its coverage includes welcome coupons and checkout, one offer per person, and unsubscribing that sticks, which are Mei's three concerns. It also tests consent rules by country and the timing of a welcome series, the sequence of emails a new subscriber receives. The skill carries out these tests with Proxy Mail QA.